**Following up on someone else's chart**

Fatima, a recruiting coordinator, sees that her manager asked Claude in Slack for a weekly chart of the interview-scheduling requests posted in their channel. The chart is useful, but Fatima plans her workload by month. She assumes she must ask her manager to redo it or start over with a request of her own.

Neither step is needed with Claude Tag. Once Claude has posted a chart in a Slack thread, anyone in that thread can ask for a different cut of the same data, not only the person who asked first. Fatima replies in the thread, mentions `@Claude`, and asks to see the same requests by month. The chart was built from channel history, which Claude Tag treats as data, so no connection is needed.